**I have the Developer role and both rate limit increase permissions. Shouldn't that be enough to ask for more capacity?**

One piece is missing: the Admin role. On Claude Platform on AWS, using **Request higher limits** on the Claude Console **Rate limits** page takes three things together:

1. The Admin role in the Claude Console.
2. `ListAccountRateLimitIncreaseRequests`, which authorizes seeing the button.
3. `CreateAccountRateLimitIncreaseRequest`, which authorizes sending the request.

While you're checking, confirm that the two IAM actions are granted with `Resource: "*"`. They are account-scoped, and a statement whose `Resource` is a workspace ARN does not grant them. Being able to read the current limits proves nothing about this setup, since viewing limits bypasses IAM action checks and requesting an increase does not.